The M&A module of the `corporate-legal` plugin, in Anthropic's claude-for-legal repository, supports both buy-side and sell-side work. Which side applies to a given deal is captured in the practice profile, the configuration file at `~/.claude/plugins/config/claude-for-legal/corporate-legal/CLAUDE.md`. The module's skills take that side into account and adjust their posture accordingly.